Generic opening messages have been getting Malik nowhere. He is a new sales development rep who has to reach the same person three ways this week: in writing, by phone, and on a professional network. He wants each attempt to mention something true about that person.

Compose Outreach, part of the Common Room plugin listed in the Claude marketplace, handles this kind of drafting. It produces three formats: emails, call scripts, and LinkedIn messages. The plugin's listing says the drafts are grounded in a contact's real activity and signals, and it describes signal data as coming from product usage, engagement, and intent.

Those formats line up with Malik's three channels. He can have an email drafted for the written approach, a call script for the phone, and a LinkedIn message for the network, each based on that contact's activity.